A status of `eligible` means that Anthropic has reviewed and approved a company's application to offer Enterprise Frontier Safeguards (EFS) to its end customers as a platform on Amazon Bedrock. While waiting for that review, the applicant checks the status by querying the `anthropic-efs-platform` program in `us-east-1` with the AWS CLI:

```bash
aws bedrock get-trusted-access-program \
  --program-identifier anthropic-efs-platform \
  --region us-east-1
```